Little translation is needed to declare an MCP (Model Context Protocol) tool on a Claude Managed Agents (beta) agent, since three fields map one to one. In Python, given an MCP `tool` object, the declaration is:

```python
{
    "type": "custom",
    "name": tool.name,
    "description": tool.description or tool.name,
    "input_schema": cast(Any, tool.inputSchema),
}
```

The `or` expression covers tools that lack a description, and the cast leaves the schema as it is. You still have to supply a `permission_policy`, because custom tools default to `always_allow`. The SDK type for this dictionary is `BetaManagedAgentsCustomToolParams`.